**Mock technical interview: making Claude call a tool through the Messages API**

**Interviewer:** A weather bot has a tool named `get_weather`. What controls whether the model calls it?

**Candidate:** The `tool_choice` parameter does. With `auto`, the default type, the model determines whether to call. With `none`, no tool is called. Type `any` compels a call to one of the tools that I supplied, and type `tool` compels a call to the one that I name.

**Interviewer:** The bot runs on Claude Haiku 5.5 and must call that particular tool.

**Candidate:** That model accepts forced calls, so I would send this:

```json
{ "tool_choice": { "type": "tool", "name": "get_weather" } }
```

I would also confirm that manual extended thinking, `thinking: {"type": "enabled"}`, isn't in the request, since a call can't be forced alongside it on any model.

**Interviewer:** Now the team wants Claude Fable 5.2.

**Candidate:** The same request gets a 400 error, because Claude Fable 5.2 doesn't accept forced calls. Switching to `any` fails the same way, and Claude Opus 5.6 has the same restriction.

**Interviewer:** What is your replacement?

**Candidate:** I leave `tool_choice` at `auto` and write in the prompt when `get_weather` should be used. I also add `"strict": true` to the tool definition, which turns on strict tool use, so each completed call matches `input_schema`, the JSON Schema for the tool's parameters.

**Interviewer:** Does that guarantee a call?

**Candidate:** No. Claude Fable 5.2 might reply without using the tool, so my code checks `content` for a `tool_use` block, which is how a call appears. With the Anthropic Python SDK:

```python
called = any(block.type == "tool_use" for block in response.content)
```